`test-fixtures/corpus/threads/INC-2048.md` is a file in the anthropics/oncall-kit GitHub repository and belongs to its test-fixture corpus of incident threads. Its heading reads "INC-2048 — 2026-07-04 (FICTIONAL — test fixture)". The thread is invented: an alerts-bot message reports `runner-orphans` firing, and a character named Dan Kovac describes orphaned agents piling up after a spot reclaim and later a merged patch. None of it records a real incident.